The CoinGecko connector, which brings live crypto market data into Claude, includes a side-by-side comparison feature. It takes 2–4 coins at a time and sets them against each other on four measures: price, market cap, FDV (fully diluted valuation) and performance. The connector's listing in the Claude marketplace on claude.com gives both the 2–4 range and the four measures.